Dependency versions at a freight-invoicing company are pinned and rarely touched. A developer there pastes in example code for fetching Anthropic's list of qualifying customers and for flagging one of them. It doesn't work, and she begins checking credentials and permissions.

An earlier check comes first. For a platform that offers Enterprise Frontier Safeguards (EFS) to its customers on Claude Platform, troubleshooting starts with making sure that the client SDK or the `ant` CLI is at its latest version. The samples for the EFS eligibility list and for marking customers as eligible need it.

She should update whichever of the two she uses and run the samples again. Remaining errors have their own fixes. For example, a 403 on a request that marks a customer goes to the Anthropic account team, unless customers apply to Anthropic directly, where that 403 is expected.